**What does bare `ant apply` do?**

*I've applied my Managed Agents files once. Do I have to list every path again after each edit? And if I give no arguments, does it scan the whole folder?*

You don't need to repeat the paths. With no file arguments, `ant apply` reconciles every file that `claude-lock.json` already tracks. That lock file is written by `ant apply` and records each resource's ID.

```sh
ant apply agents/summarizer.md environments/cloud.yaml   # first run
ant apply                                                # later runs
```

The scope of the bare command comes from the lock file. Walking a directory tree is what happens when you pass `.` or a directory. Use Anthropic's `ant` CLI 2.18.0 or later for `ant apply`.